**Q: My MCP tool can return Markdown now, but the output looks like a data dump with some hash marks added. What should it actually look like?**

The mcp-builder skill in the anthropics/skills repository lists five rules for Markdown, the human-readable output format, in its Node/TypeScript guide. That guide covers v1 of `@modelcontextprotocol/sdk` and is intended for projects already on v1.

- Use headers, lists and formatting for clarity.
- Convert timestamps to a human-readable format.
- Show display names with IDs in parentheses.
- Omit verbose metadata.
- Group related information logically.

The guide's user-search example applies the rule on names and IDs by giving each user a header line:

```typescript
lines.push(`## ${user.name} (${user.id})`);
```